Nobody at a flashcard app for language learners asked the agent to split up its work. Yet a request for a big vocabulary deck led to many helper agents running in the background on the company's self-hosted Claude Managed Agents server.

That behavior comes from dynamic workflows, a beta feature in which an agent writes a script that starts many agents and combines their results. The server runs the script in the background as a workflow run. Two defaults explain the surprise. The server has dynamic workflows on from the start, and an agent whose multiagent type is `multiagent_20261001` has workflows unless its own definition turns them off. An agent of that type can begin a run unprompted.

To stop it for this one agent, its owner turns workflows off in the agent's workflow settings. To stop it server-wide, the operator turns dynamic workflows off in the settings file.